Licensed attorneys should review every output, according to the listing of a Claude marketplace plugin that automates legal work. The work in question is contract review, NDA (non-disclosure agreement) triage, compliance workflows, legal briefings and templated responses, all of which an organization can configure to its own playbook and its own risk tolerances. That warning belongs to the plugin called Legal.